Claude Opus 4.8 can be reached through seven platforms:

- Claude API
- Amazon Bedrock
- Amazon Bedrock (bedrock-runtime)
- Claude Models on Google Cloud (Google managed)
- Claude Models on Google Cloud (Anthropic managed)
- Microsoft Foundry
- Claude Platform on AWS

The two Amazon Bedrock entries count separately, and so do the two Google Cloud entries. Claude Opus 4.8 is a legacy model, and Claude Opus 5.6 is the current Opus model.